The Anthropic Python SDK is typed for the documented Claude API, yet a response property outside those types remains readable. If you know its name, use attribute access on the response object, as in `response.unknown_prop`, with the real name in place of `unknown_prop`. If you want every such property at once, the Pydantic model provides them as a dict under `model_extra`.

```python
response = client.messages.create(...)

one_value = response.unknown_prop
all_extras = response.model_extra
```